# Troubleshooting: API key headers in the Anthropic Ruby SDK after upgrading

These entries apply to the Ruby SDK release that uses Claude API version `2026-10-21`, where `Anthropic::Client` and `Anthropic::AWSClient` send an API key in `Authorization` as a bearer value.

**My proxy reads `x-api-key` and no longer finds the key.** If the proxy can't be changed, move the key back with a middleware, a lambda that rewrites the request before passing it on:

```ruby
send_x_api_key = lambda do |req, nxt|
  next nxt.call(req) unless req.headers["authorization"] == "Bearer #{api_key}"
  nxt.call(req.with(headers: {**req.headers.except("authorization"), "x-api-key" => api_key}))
end

client = Anthropic::Client.new(api_key: api_key, middleware: send_x_api_key)
```

**I use `Anthropic::AWSClient` and can't register that middleware.** This client has no `middleware:` argument. Attach the lambda to every request with `request_options: {middleware: send_x_api_key}`.

**The key still goes out although I pass `extra_headers: {"x-api-key" => nil}`.** The key isn't in that header anymore. Write `extra_headers: {"authorization" => nil}` to keep it off the request.

**One request needs a different key.** Set `"authorization"` to `"Bearer #{other_key}"` in that request's `extra_headers`. Don't put the other key in `"x-api-key"`.

**My authentication token disappeared.** This happens when code that cleared `x-api-key` in order to send only a token gets rewritten to clear `authorization`, which is the header that carries the token. Delete the header removal altogether. Then check which credential the client holds, because it holds just one. With nothing passed in code and with `ANTHROPIC_API_KEY` and `ANTHROPIC_AUTH_TOKEN` both present, the key wins, so pass the token as `auth_token:`.